A person who opted in to sharing voice mode or dictation audio with Anthropic may want a copy of what they shared. Sharing happens on Claude for iOS and Android for Free, Pro, Max, and Ultra plans, and audio that wasn't shared isn't kept. The way to obtain the shared recordings is to export Claude data, since the resulting download contains them.